On Claude Platform on AWS, a request to update a Managed Agents session says which workspace it targets through a header, not through the URL path. The curl call for the beta Update Session operation (`POST /v1/sessions/{session_id}`) reads the workspace ID from `$ANTHROPIC_AWS_WORKSPACE_ID` and sends it next to the SigV4 signing options and the `x-amz-security-token` header. The header that holds this ID is `anthropic-workspace-id`, written in full as `anthropic-workspace-id: $ANTHROPIC_AWS_WORKSPACE_ID`.